# Questions about three Claude API levers that buy quality or speed

**Does every item on Anthropic's list of cost levers lower the bill?**
No. Anthropic's recommended sequence for Claude Platform runs: prompt caching, the 1-hour cache duration, input trimming, tool search, data files through code execution, the Batch API, a prompt audit against the current model, a model upgrade, lower effort, re-running failures, shorter answers, a higher `max_tokens`, the advisor, the orchestrator, and fast mode. Three entries near the end (`max_tokens`, the advisor and fast mode) show no saving.

**Why raise `max_tokens` at all?**
The `max_tokens` parameter caps the output of a request, and raising it is a way to gain quality. When Anthropic set it to 64,000, one coding benchmark solved up to 57 points more tasks, and cost per solved task did not go up. A second benchmark gained nothing, so the result depends on the workload. Latency was neutral.

**Is an advisor a cheap way to get better answers?**
In the advisor strategy, the working model consults a second model. On a coding benchmark in Anthropic's tests, this cost about 2.1 times as much as the model alone and added about 1.4 calls per attempt. The coding gain was small enough that it may be chance, and quality dropped on chart reading.

**What does fast mode change?**
Fast mode raises output speed to as much as 2.5x more output tokens per second and leaves quality unchanged. Tokens are billed at twice the standard prices, so it suits cases where speed is worth a doubled rate.

**Do these figures carry over to my application?**
They reflect list prices at the time of measurement and will drift as models and prices change. Confirm them on your own tasks.